**A cost that catches up seconds after the answer**

Anika, a backend developer, sees something odd in the Code tab of Claude Desktop on third-party (3P). Claude's answer ends, the cost above the message box stays the same, and a few seconds later it goes up. Her project has a Stop hook.

The figure comes from the status line, printed by the program set in `sessionStatusLine` (version 4.4212.0 or later). Claude Desktop runs that program when Claude finishes a turn and also when the turn's result arrives. The result closes the turn, and Claude Desktop doesn't add the turn to the session cost until then. That can be seconds after the answer ends, for example when a Stop hook runs first.

The program can then run twice for the turn, and the first run's `cost` may not include the turn yet. Anika reads the figure after the second run.